**Do we need a particular model to use the Safety Cases API?**

*Half our traffic runs on Claude Haiku models through Claude Platform on AWS, and the rest goes through the Claude API. Is this API limited to the big models?*

It isn't tied to any one model. The Safety Cases API lets your tools find, read, and respond to the Safety Cases that Anthropic sends your organization, and it is in beta on every model. Its API support covers the Messages API, with beta status and all models, on three platforms: the Claude API, Claude Platform on AWS, and Claude Models on Google Cloud (Anthropic managed). Both of your platforms are on that list. The beta label applies to all three, so none of them offers a generally available version.